**When your organization doesn't permit a plugin marketplace source**

Administrators can limit which plugin catalogs, called marketplaces, Claude Code may use. They do it through two managed settings, `strictKnownMarketplaces` and `blockedMarketplaces`. If you try to add or update a marketplace from an unpermitted source with `/plugin marketplace add` or `update`, or to install from it, you have two ways forward: pick a source from the allowed ones shown in the refusal, or request that your administrator allow yours. The refusal reads `Marketplace source '<source>' is blocked by enterprise policy`.